**Surely keeping the Files API beta header around is harmless? Our Go code reads each Claude file's expiry time, and I'd rather not touch working code.**

It does change the response. When a Files API request still sends `files-api-2025-04-14`, the file's expiry time comes back only if one was set on that file. Since your code works with `ExpiresAt`, the metadata field that holds the expiry, the recommended path is `client.Files` with no beta header. The Files API is out of beta, and the header-free route needs Claude API Go SDK 1.65.0 or later, so confirm your version when you remove it. On that route, a file without an expiry shows `ExpiresAt` as the zero `time.Time`.